A team running an application on a Claude API beta feature may need two kinds of help. If something is going wrong in production, the place to turn is Anthropic support at https://support.claude.com/. If the question is what has changed in an experimental feature enabled through the `anthropic-beta` header, for example context editing under `context-management-2025-06-27`, updates to betas appear in the release notes.